An antique-furniture dealer's agent compares auction listings across the web, and the owner allows five dollars per search. The developer's first draft checks the running cost in a loop and cuts the job off when the number gets too high.

Claude Managed Agents (beta) has a built-in replacement for that loop: the session budget, a hard dollar cap enforced at public list rates. The platform prices the session's consumption continuously. Once the list cost reaches the cap, it pauses each thread before that thread's next model request. The budget amount is given in cents, so `"500"` means $5.

When a thread pauses at the budget, the session emits a `session.usage` event holding both `usage` and `budget`. The **Session** tab of the Claude Console's session viewer also shows spend against the budget.